A computer science student keeps seeing several product names from one company in job postings and cannot tell which tool stores what. The company is Grafana Labs, which has worked on how organizations visualize and understand their data since 2014. Anthropic's Grafana case study describes its observability stack, in which each tool covers one kind of work. Grafana is for visualization. Mimir is for metrics, Loki is for logs, and Tempo is for traces. Pyroscope is for continuous profiling. The case study says companies worldwide rely on these tools to monitor critical systems, from everyday applications to high-stakes environments where downtime isn't an option. Grafana Labs also uses Claude to power Grafana Assistant, which lets teams work with observability data in natural language.